Open the message, open the block, send text, close the block, report message-level updates, close the message: a Claude API reply with one text block goes through those stages when it streams over raw HTTP as Server-Sent Events (SSE). Each stage has its own event type. The block's three stages are `content_block_start`, `content_block_delta` and `content_block_stop`. The update that comes after them is `message_delta`. The outer frame consists of `message_start` at the beginning and `message_stop` at the end.

```
message_start, content_block_start, content_block_delta,
content_block_stop, message_delta, message_stop
```